**Calling List Work Items with curl on the Claude API**

List Work Items (beta) is called on `api.anthropic.com` with a GET request that puts the environment ID in the path. In the command below, `$ENVIRONMENT_ID` holds the environment's ID, and the placeholder after `Bearer` stands for the environment key. The endpoint rejects a Claude API key in that position.

```bash
curl https://api.anthropic.com/v1/environments/$ENVIRONMENT_ID/work \
    -H 'anthropic-version: 2026-10-21' \
    -H 'anthropic-beta: managed-agents-2026-04-01' \
    -H "Authorization: Bearer <environment key>"
```